A developer named Sofia is setting up a custom connection so that Claude can call her team's services from Slack. She copies a list of hosts from her app's configuration into the form, and the connector won't save. The list includes `api.anthropic.com` next to her company's own API host.

That entry is the cause. In Claude Tag, a connector gives Claude its own credential for a tool, and **Allowed websites** lists the hosts the credential may be sent to. A connector can't be saved if **Allowed websites** includes a host under any of these domains:

- `anthropic.com`
- `claude.ai`
- `claude.com`

Sofia removes `api.anthropic.com`, checks that nothing else in the list belongs to those three domains, keeps her company's API host, and clicks **Connect** again.